`anthropic_federation_rule_workspace`, the resource in the public beta Anthropic Terraform provider that enables a federation rule for a workspace, exposes four read-only attributes: `created_at`, `created_by_actor_id`, `id` and `workspace_name`. All four have the type String. They are listed as read-only in the schema, separately from the two required arguments, `federation_rule_id` and `workspace_id`, which the configuration supplies.